**`memory` in `tools`, clearing in `context_management`**

The `memory` tool (type `memory_20250818`) and tool result clearing (`clear_tool_uses_20250919`, a beta context editing strategy) are enabled in a single Claude API request, together with the `context-management-2025-06-27` beta. In Python:

```python
client = anthropic.Anthropic()

response = client.beta.messages.create(
    model="claude-opus-5-6",
    max_tokens=4096,
    messages=[{"role": "user", "content": "Start the refactor."}],
    tools=[{"type": "memory_20250818", "name": "memory"}],
    betas=["context-management-2025-06-27"],
    context_management={"edits": [{"type": "clear_tool_uses_20250919"}]},
)
```

Claude Opus 5.6, used here, and Claude Sonnet 5.6 receive no API warning before clearing, so test whether Claude saves what it needs in time.